**Q: Bot that transcribes Zoom calls and runs AI analysis. Which pattern and skills?**

Real-time media events. The partner-built Zoom plugin for Claude calls this Pattern 4 in its guide "Retrieve Meeting Details and Subscribe to Events", and lists bot-based transcription, recording and AI analysis as the cases it suits. The skills run in the order `zoom-rest-api` → `rtms`: the REST API skill retrieves the meeting details, and the `rtms` skill covers the real-time media side. The guide also describes RTMS as meeting-specific, delivering events and media only for a particular meeting.